`content_block_stop` on the `server_tool_use` block named `advisor` marks the moment a streamed Messages API response pauses for the Claude API's beta advisor tool. That block announces that the executor model is calling the advisor model, whose sub-inference does not stream. Once the advisor finishes, the full `advisor_tool_result` is delivered in one `content_block_start` event with no deltas. The executor's output then resumes streaming, and a `message_delta` event follows with an updated `usage.iterations` array that includes the advisor's token counts.